Hitting Claude usage limits sooner than expected can come from the kind of work being requested. A quick question takes a smaller share of usage than a task in which Claude moves through many steps, for instance reading files and then producing a document. Work of that second kind is what Claude Cowork sessions do, so someone who selects **Cowork** in the legacy message box (where it sits apart from **Chat**) and runs multi-step tasks may reach limits quickly.